A scheme, a host, and a port, with nothing after the port, make up the internal URL that a Claude Enterprise MCP tunnel accepts for a server. Give that URL a name limited to lowercase letters, digits, and hyphens, and the pair is a route, for instance `docs: http://docs-mcp.example.corp:8080`. Choosing `https://` as the scheme brings one more need: either `include_system_cas` or a mounted `ca_file` from the proxy settings. One or more of these routes belong in `gateway.config.routes` in the Helm `values.yaml`.